How long can a museum audio-guide app keep its current model? The developer has agreed to freeze the app's backend for an exhibition that runs until March 2027, and he needs a date to put in the project plan instead of a guess.

The app generates exhibit commentary with Claude Opus 4.8, a legacy model on Claude Platform. Anthropic's commitment is that Claude Opus 4.8 will be retired no sooner than May 28, 2027, one year after its release on May 28, 2026. The exhibition ends before that date, so the freeze fits inside the commitment. May 28, 2027 is the earliest possible retirement date rather than a scheduled shutdown day, so the plan should read "not sooner than May 28, 2027". For work after the freeze, Anthropic suggests considering a move to Claude Opus 5.6, the current Opus model.